The back office of a wholesale supplier has a "process this ticket" button. It sends the ticket to the Claude Messages API with three tools: `get_order_info`, `send_email` and `create_invoice`. Sometimes the reply is a paragraph of text and no action follows.

That outcome is permitted under `tool_choice` `{"type": "auto"}`, the default when tools are present: Claude can call any of the three or answer with no call. Switching to `any` removes the text-only path. Claude still selects the tool, but it has to call one. In a Python SDK request to Claude Opus 5, the setting looks like this:

```python
tool_choice={"type": "any"}
```

The model matters here. Claude Fable 5.2 and 5.1, Mythos 5.2 and 5.1, Opus 5.6 and 5.5, and Sonnet 5.6 and 5.5 return a 400 error for `any`. On other models it works with adaptive thinking but fails with manual extended thinking.